**Q: Am I correct that Spellbook wants Claude to do more than review contracts?**

A: Yes. Anthropic's case study on the legal AI company Spellbook says that, looking ahead, the team wants Claude to move from reviewing agreements to actually running them. This is stated as the team's goal. Reviewing was already happening at volume, with Spellbook's Claude-powered agents handling about 530,000 contract reviews a month. Alongside that goal, the case study points to Spellbook's recently launched autonomous contract management, which moves an agreement through an organization from a salesperson's request, through triage, review, and negotiation, to storage and long-term monitoring.